**Who looks at flagged traffic under Enterprise Frontier Safeguards? I figured Anthropic staff still did unless we flipped a setting.**

Your own people do. With Enterprise Frontier Safeguards (EFS), the beta Zero Data Retention offering for eligible organizations on Claude's most capable models, Anthropic Human Review is always off, so it isn't something you need to disable.

The work is split in two. Anthropic runs automated safety monitoring, and that monitoring finds the flagged cases, which are called Safety Cases. Reviewing those Safety Cases falls to people at your organization, and reviewers at Anthropic don't do it. Plan on having someone on your side handle that review when you adopt EFS.